**Can I watch a Claude Managed Agents session somewhere besides my terminal?**

*I'm new to this and just created my first session from a Python notebook. Is there a web page where I can see it running?*

Yes, a session can be watched in the Console. The URL pattern is `https://platform.claude.com/workspaces/default/sessions/{session.id}`, with your session's id as the last part. After you create the session with the Python SDK's `client.beta.sessions.create`, print the link like this:

```python
print("session:", session.id)
print(f"Watch in Console: https://platform.claude.com/workspaces/default/sessions/{session.id}")
```

In the Claude Cookbook's MongoDB Atlas fraud-review example, the printed id begins with `sesn_`: it is `sesn_01LbAUC1V36CQS3Sk26eixTc`. That id belongs to the example run, so open the link that your own code prints.